**Q: I assume I need to generate an API key in Linkly and paste it into Claude before the connector works. Correct?**

No, there is no key to handle. The Linkly connector for Claude authenticates through OAuth, an authorization method in which you sign in with your Linkly account. The Claude marketplace listing states it directly: "Sign in with Linkly via OAuth; there are no API keys to copy or paste." After that sign-in, the connector's work on short links, click analytics, custom domains and click webhooks happens within your authenticated workspace on Linkly, the link-management and analytics platform.